`input_json_delta` is the part of a Claude API stream that carries a tool call's input, and its timing depends on how the tool is defined. When the tool has no `eager_input_streaming: true`, the API buffers each input parameter, and the `input_json_delta` events then come through together in a single burst at the end. Adding the flag to the tool definition makes the input stream as it is generated. The flag belongs to the individual tool, so streaming the request does not remove the buffering.

```typescript
eager_input_streaming: true, // set on the tool
```